# Reference: what Claude displays while checking an Azure Key Vault CMEK key

Claude Platform and Claude Enterprise each check a customer-managed encryption key (CMEK) from Azure Key Vault, but the check starts differently and reports in different words.

| Product | How the check starts | Pass | Fail |
| --- | --- | --- | --- |
| Claude Platform | Click **Verify** beside the key in the **Encryption keys** list | **Connected** | **Connection failed** |
| Claude Enterprise | Follows the click on **Add**, and lasts up to 30 seconds | **Encryption key configured.** | **The encryption key couldn't be added.** |

**Meaning of a pass.** On Claude Platform, **Connected** leaves one step open: attaching the key to a workspace, which can't be undone. On Claude Enterprise, the success message means the key has been added, also permanently, and it protects data written from then on.

**A cause of failure to rule out.** Verification cannot succeed on a key that lacks the organization tag, `anthropic-org-<ORGANIZATION_UUID>=true`, with the Anthropic organization ID in lowercase. A key that was already in the vault is acceptable, provided that it has the tag and is a supported type: 256-bit AES (`oct-HSM`), or RSA (`RSA-HSM` or `RSA`) of 3072 bits or more.

**A setting that seems absent.** After a pass on Claude Platform, an administrator in an organization with legacy zero data retention (Legacy ZDR) selects a workspace and finds no **Encryption key** control. Selecting **Standard data retention** for the workspace makes it appear. Such an organization also sees the data retention terms after **Save** and must click **Accept**.